To narrow a Claude Tag authorization server connection so that it covers only paths beginning with certain strings, open the **Edit connection** dialog in federated agent access. The strings you enter there can't widen access past **Allowed API paths** if the connection has any listed, and an asterisk in them stands for itself rather than for any text. The setting that holds these strings is **Path prefixes**.